A tool-running loop, a streaming call and a plain message request can all begin failing with the same `TypeError` after the `anthropic` Python SDK goes from 0.x to 1.x. If each passes a sampling value, the cause is shared: the method signature no longer includes that argument. The names in question are `top_k`, `top_p` and `temperature`, dropped from `create()`, `stream()` and `parse()` under both `messages` and `beta.messages`, and also from `beta.messages.tool_runner()`.

```python
# raises TypeError in 1.x
runner = client.beta.messages.tool_runner(..., temperature=0.2)
```